Prompts to Claude are already screened at a solar panel installer, but attached site surveys never show up at the screening server. The developer has added rules for files and wants them used.

Inference hooks on Claude Enterprise provide **Check files**, a beta switch that is off by default. When it is on, the AI security server gets a file frame for each file that a file check covers, and the file waits for the verdict. Coverage is partial, since a file check doesn't cover every upload.

Turning the switch off has side effects. **Send file content**, which adds the whole file to the frames, goes off with it, and the file size limit stops applying. Re-enabling **Check files** doesn't restore **Send file content**, so the developer would have to turn that on again separately.